**`stage_promotion` vs `stage_price_update` in the travel example of anthropics/commerce-agents: what's the difference?**

One is tied to dates and the other is the standing price. In `MockTravelMerchant`, defined in `api/mock_merchant.py`, `stage_promotion` is a move in the nightly rate for a date window, and it is applied as a rate override. `stage_price_update` moves the base rate, which is the price in the catalog. `MockTravelMerchant` is the ACME Travel example's `MerchantBackend`, the mock backend on the supplier's side. It covers the stays in the occupancy fixture and sits over the same `MockTravel` backend that the storefront uses. Analysis is turned off in it.